**Do crashed cases count as failures in the average?**

*We've always left every zero in the score, on the theory that a zero is a zero. Does that hold when tuning a Claude app against an eval?*

No, because a zero has two possible origins. It is either a harness error, where the eval machinery failed, or a grader verdict, where the output was judged and scored zero. Before round 1 of the `/claude-api hillclimb` workflow, triage every zero-scoring baseline case, not just a sample, into one of those two classes. Read the per-case error field or the errors sidecar, wherever your runner records failures. Then exclude the harness-error cases from the scored denominator and keep the grader verdicts in it.